# Impact analysis: two onboarding paths for Enterprise Frontier Safeguards

Before building an onboarding flow for Enterprise Frontier Safeguards (EFS), a platform that serves Claude to end customers needs one answer: has Anthropic said that the platform's customers apply to Anthropic directly? The answer decides which components are worth building.

## If the platform marks customers

A *mark* is the platform's statement on a user profile that the customer is eligible. This path needs:

- **An eligibility step.** Where Anthropic approved the platform's criteria in writing, they run first, with the criteria, date and result kept on record. Customers who fall short are also looked up in Anthropic's eligibility list.
- **A marking call.** A single create request can produce an already marked user profile when it carries the `platform-efs-attestation-2026-11-05` beta and `policy_attestations`. SDK and CLI users call the beta create method and pass the beta. The same two additions serve zero data retention (ZDR), so one implementation covers both offerings.

## If customers apply to Anthropic

| Component | What happens to it |
| --- | --- |
| Eligibility list lookup | Dropped, because the platform doesn't receive the list |
| Marking call | Dropped, because the platform doesn't mark customers |
| Bucket and key | Each customer must hold their own |
| Safety Case review | Each customer reviews their own Safety Cases |
| ZDR setup | Follows the process for letting end customers apply for ZDR, in place of checking eligibility and marking |

On this second path, the onboarding material should tell each customer early about the bucket, the key and the Safety Cases, since the platform can't take those over.